An `AlreadyExists` message after `kubectl create namespace mcp-tunnel` appears when you reuse the namespace of a removed Claude Enterprise MCP tunnel install. Run `kubectl -n mcp-tunnel get secrets` to judge it. The error is harmless only when no Secret of that install predates this step, because setup keeps a certificate authority (CA) that it finds in the namespace. If an earlier Secret is listed, redo the step under another install name, and delete `tunnel-connect` from the old namespace if the step created it there.